**How a location shared with Claude is used**

Restaurant recommendations for a particular city are one example of the relevant information that Anthropic helps pull for a query by using a user's location, provided the user chooses to share that location with Claude. Privacy Policy changes first dated September 28, 2025, and made effective October 8, 2025, addressed this in Section 10 (Legal Bases for Processing). Device location was included there in a newly added item named "Technical Information".